**We had an hourly Managed Agents deployment paused for two days. I'm assuming that when I turn it back on, it'll catch up on all the runs it skipped?**

It won't. Unpausing a scheduled deployment in Claude Managed Agents (beta) picks the cron schedule back up at the next scheduled occurrence, and the triggers that fell inside the paused period are not backfilled. Your hourly job simply fires at its next hourly slot. The Python SDK call is:

```python
client.beta.deployments.unpause(deployment.id)
```

This also clears the `paused_reason` field that pausing had set. Should you want work done before the next slot arrives, `client.beta.deployments.run(deployment.id)` creates a session immediately, outside the schedule.